The connectivity check for a Claude Tag Google Cloud identity connection reads a Cloud Storage bucket's metadata. Start a new thread in a channel where the connection applies and send this prompt, replacing `example-reports` with a bucket the identity can read:

```text
@Claude Connectivity check for this channel's Google Cloud connection. Please run exactly:

curl -sS -o /tmp/resp.txt -w '%{http_code}' https://storage.googleapis.com/storage/v1/b/example-reports

and tell me the HTTP status code it prints, then paste the contents of /tmp/resp.txt.
```

The identity needs the `storage.buckets.get` permission on that bucket, and `storage.googleapis.com` has to be listed under the connection's **Allowed hosts**.